A three-person team makes scheduling software for dance studios. Their booking MCP server runs on one private machine, they have no identity provider set up for machine logins, and they worry that this rules out connecting a Claude agent to it.

MCP tunnels on Claude Platform, a research preview available by request, offer a manual flow for this case. Programmatic access through Workload Identity Federation is recommended, but skipping it is fully supported. After creating the tunnel in the Claude Console, the team does three things:

1. Get the tunnel token from the tunnel's detail page.
2. Generate a CA certificate and register it on the tunnel.
3. Supply the token and their server certificate as secrets to the tunnel stack, the software running inside their network.

Both deploy guides, Helm and Docker Compose, have a **Without programmatic access** tab for this path.